Tools, resources and prompts can each be defined with MCP, and Claude Academy devotes a lesson to defining each of the three. The client side gets lessons too: MCP clients, implementing a client, accessing resources and prompts in the client. One more lesson is about the server inspector. In the course "Claude with Google Cloud's Vertex AI", this material makes up the section named after what MCP stands for, "Model Context Protocol".